A school's IT technician, Marek, has a cart of mixed computers and a request from teachers to put Claude's app on them. Before he starts, he wants to know which machines are too old.

Claude Desktop, the desktop app for Claude, has these system requirements:

- **macOS:** macOS 13 (Ventura) or higher.
- **Windows:** Windows 10 or higher.
- **Linux (beta):** Ubuntu 22.04 LTS or later, or Debian 12 (bookworm) or later, on x64 or arm64.

Marek sorts the cart against that list. A Mac still on macOS 12 falls below the minimum and needs macOS 13 or newer first. The Windows 10 laptops qualify as they are. A Debian 11 machine doesn't meet the requirement, while the arm64 computer running Ubuntu 22.04 LTS does, because both x64 and arm64 are supported on Linux.